An engineering manager must pick one AI model for jobs as different as reading scientific reports and writing software. She wonders how another company with mixed needs decided.

Charm Industrial, a carbon removal company, evaluated multiple AI models and chose Claude. In Anthropic's case study, Head of Product Kevin Niparko called the deciding factor "the optimal balance of intelligence and speed." He said: "Claude delivers exactly what we need—high intelligence that consistently provides accurate answers without the long wait times we've seen with other models." The decision rested on processing diverse data types accurately and returning results quickly. That balance mattered because Charm's uses vary widely, running from the analysis of complex geological surveys to generating code for system migrations.